Nadia, a data engineer, wanted to pick up a Claude Code conversation with a cap on its turns, so she added `--max-turns` to `claude --resume`. The conversation was still running as a background session, and Claude Code sent nothing and exited with status 1, because flags that limit the run prevent it from opening a running session.

She has two ways forward. Adding `--fork-session` to her command resumes a copy of the conversation instead of the original.

If she needs the original conversation to continue with her flags applied, and agent view is on, she stops the background session:

```bash
claude stop <id>
```

Then she repeats her `claude --resume` command. The same two options apply when the refusal comes from piped input or output or from flags such as `--model`. With agent view turned off, `--fork-session` is the one that applies.